**Q: How should the top of the page look on a tear sheet made with the S&P Global skill? My draft lists everything down the left side.**

The `tear-sheet` skill in the S&P Global plugin (anthropics/financial-services) rules that layout out. It specifies a full-width navy (#1F3864) banner with the company name in white, followed by a borderless, unshaded two-column table with 50% column widths. Company identifiers go left: ticker, HQ, founded, employees, sector. Financial identifiers go right: market cap, EV, stock price, shares outstanding. Each field is a bold label and regular value on one line, such as "**Market Cap** $124.7B". The exact fields vary by audience. The skill calls this spread "the single most important visual signal that distinguishes a professional tear sheet from a default document."